**Which tool replaces a hand-created environment key?**

Who created an environment key decides how it gets replaced in self-hosted Claude Managed Agents. A key that came from the Helm charts is renewed by upgrading the server chart. A key that you made for your own workers never gets that treatment, since the charts look after only their own. For those keys, you create a replacement, move the workers over, and revoke the old one using the admin CLI shipped at the top of the release archive: `cma-server-admin`.